Wei, a systems administrator at a university IT group, wants Claude to join every new outage channel in Slack automatically. Out of shell habit he types `incident-*` as the pattern, and it isn't accepted.

He is setting a channel-name prefix in Claude Tag on-call, the incident response feature set up at `claude.ai/oncall` on the Team and Enterprise plans. The prefix has Claude join public channels with matching names. It matches names literally, so wildcards aren't accepted. The rules for a prefix are:

- It takes lowercase letters, numbers, hyphens, periods, and underscores.
- It runs 3 to 79 characters.
- It starts with a letter or number.

Wei drops the asterisk and enters `incident-`. By the same rules, `Incident-` fails for its capital letter, `_outage` for its first character, and `ir` for being too short.